**Checking that a telemetry destination accepts spans**

To find out whether a telemetry destination accepts what the Claude API sends it, ask the API to deliver a single test span and report the destination's answer. That check is a POST request to the destination's own path with `/test` appended. The operation is called Test a Telemetry Destination, and its full route, with the destination's ID filled in for `{destination_id}`, is:

```
POST /v1/organizations/telemetry_destinations/{destination_id}/test
```